**When the Claude Code installer picks the wrong libc variant on Linux**

A Linux machine uses either glibc or musl as its C library, and the Claude Code binary has to match. The installer can end up fetching the wrong variant, and the symptom shows after installation as a complaint about missing shared libraries. File names to look for in the error include `ld-linux-aarch64.so.1` and `ld-linux-x86-64.so.2`. A typical line reads `Error loading shared library ld-linux-x86-64.so.2: No such file or directory`. Seeing one of these makes a musl or glibc binary mismatch a likely explanation, though not a certain one.